**Q: So this is odd. I downloaded an Artifact version as a ZIP from the Compliance API, got a `200`, and it opens fine, but there's no `files/` folder at all. Is it corrupt?**

Not on that evidence. An archive from `GET /v1/compliance/apps/code/artifacts/{artifact_id}/versions/{version_id}` with `multi_file_format=zip` can leave out some of the version's files, even all of them, and the response is still a `200`. An archive that holds no file has no `files/` folder.

Open the index, `files.json`, in the top-level folder. Its `files` field lists what the archive holds, and `omitted_files` lists the version's files that it leaves out. Read both fields for every archive. If `files.json` itself is missing, treat the archive as incomplete.